Translators at an agency upload everything from one-line slogans to entire manuals. The intake assistant should read short uploads whole and fetch a digest for long ones, and the developer currently hard-codes that choice in her backend before each request.

She can leave the decision to Claude with programmatic tool calling, where Claude's own code, running in a code execution container, invokes her tools. The script looks at one tool's result and picks the next tool accordingly, with no model round trip between the two calls. In this Python example of what `claude-opus-5-6` can write, files with a size below 10000 go to `read_full_file` and all others to `read_file_summary`:

```python
path = "/tmp/example.txt"
file_info = json.loads(await get_file_info({"path": path}))
if file_info["size"] < 10000:
    content = await read_full_file({"path": path})
else:
    content = await read_file_summary({"path": path})
print(content)
```

Tool results arrive as strings, hence `json.loads`. The feature requires code execution version `code_execution_20260120` or later, named in each tool's `allowed_callers`.